# Troubleshooting: Retrieve a Message Batch (Claude API)

These entries cover `GET /v1/messages/batches/{message_batch_id}`, the endpoint of the Message Batches API that returns a `BetaMessageBatch` object.

## The response is 200, but the batch's results are missing

Nothing has failed. This endpoint hands back the batch object only. The results are reached by requesting the URL found in the response's `results_url` field. For the example batch `msgbatch_013Zva2CMHLNnXjNJJKqJ2EF`, that value is the batch URL plus a `/results` suffix:

```
https://api.anthropic.com/v1/messages/batches/msgbatch_013Zva2CMHLNnXjNJJKqJ2EF/results
```

## The response is HTTP 400

The status number alone does not identify the error, because two error codes listed for this endpoint share it. Open the response body and read `error.details.error_code`:

| Value of `error.details.error_code` | HTTP status |
|---|---|
| `claude_code_key_creator_not_member` | 400 |
| `organization_on_hold` | 400 |

These two codes are not the only possible failures. Like any method of the Claude API, the retrieve call can also return the general HTTP errors, so error handling should not assume that every failure carries one of the two codes.

## It is unclear which headers to send

Three headers are defined for this endpoint, and each is marked optional. `anthropic-version` is a string, and the example requests set it to `2026-10-21`. `anthropic-beta` is an array of `AnthropicBeta` values. `anthropic-workspace-id` is a string. Credentials are separate from these three: the example request to `api.anthropic.com` sends `Authorization: Bearer $ANTHROPIC_API_KEY`.